Anthropic's hiring-screener skill, in the small-business plugin, prescribes a fixed order of steps to avoid the prestige proxy, its term for ranking candidates on school name, resume polish or inflated titles instead of competence. Claude is told first to strip names, schools and formatting before any scoring. Next it compares the work each candidate describes against the rubric's criteria. Identity is brought back only once the ranking is done.